A support team manager knows one of her agents posts in Slack all day, yet the agent's Claude figure for Slack looks small, and she wonders whether the report is broken. The number comes from `claude_tag_metrics.active_message_count` in the Claude API's List User Activity endpoint (`GET /v1/organizations/analytics/users`, for Claude Enterprise organizations, with a `read:analytics` API key).

The field counts only the Slack messages that made the user active in Claude Tag: @-mentions, direct messages, group direct message asks, and thread posts that Claude answered. Every other Slack message is left out, which explains the gap. The `claude_tag_metrics` object covers users who have linked a Claude account; activity from unlinked Slack users shows up only in the `/summaries` Claude Tag counts. On deployments that do not offer Claude Tag reporting, the object is omitted from the response.